A podcast-transcript summarizer chunks its input using token counts and size limits tuned for Claude Fable 5. Its maintainer worries that upgrading to Claude Fable 5.2 means recalibrating all of that logic.

Those parts carry over. Claude Fable 5.2 has the same API surface, the same context window and output limits, and the same tokenizer as Claude Fable 5. Adaptive thinking, in which the model determines when and how much to think, is always on in both. The chunking code can stay as written, and the model ID changes like this in Python:

```python
model = "claude-fable-5"  # Before
model = "claude-fable-5-2"  # After
```

The upgrade still has breaking changes to check elsewhere. On Claude Fable 5.2, for example, forced `tool_choice` returns a 400 error, and so does sending thinking blocks back after editing earlier turns.